**Check how the service authenticates before turning off body injection**

Does the service take its key from a header or from the request body? For a Claude Managed Agents (beta) vault credential, the answer comes first, because a body-authenticated service will see only the placeholder and refuse the call once body injection is off. For a header-authenticated service, send both fields explicitly, since omitting the object at creation turns on header and body alike, and updates leave unsent fields untouched. The value is `{"header": true, "body": false}`, set on `injection_location`.